**I was planning to put personal details about our users into user profile `metadata`, since we have CMEK and it's all under our key. Any problem?**

Yes, the premise is mistaken. User profiles on Claude Platform are not covered by customer-managed encryption keys (CMEK). Profile fields such as `name` and `metadata` are encrypted with Anthropic's key, even when your own key is set up. The user profiles feature remains available, so you can go on using it, but don't store sensitive personal data in profile `metadata`. Review what you intended to write to that field and leave out anything sensitive.